**Profile: Mark Pike, a Lawyer Who Builds with Claude Without Coding**

A vintage payphone sits on Mark Pike's desk at Anthropic. Tapping a "legal challenge coin" against it makes it ring. An AI bot picks up, works out what the caller needs and routes them to the right attorney. Pike built the device, and he does not know how to code.

He describes the arrangement as a partnership. "I partner with Claude to tackle certain projects that involve coding, but I am not the one coding. I'm just very good at troubleshooting," he said. His first look at Claude Code was not encouraging: the scrolling code struck him as "something from the Matrix." What changed his view was typing an ordinary sentence about what he wanted and seeing it work. Anthropic's guidance for lawyers adopting AI draws on that experience and tells them to use natural language to describe what they need.

Pike is Associate General Counsel and a product lawyer at Anthropic. He is the subject of the company's article of December 8, 2025, "How Anthropic's legal team cut review times from days to hours with Claude." It explains how the legal team uses Claude to build workflows, no coding required, for repetitive tasks like marketing content review and contract redlining.

His stated aim extends past saving time. "The goal was to turn the legal team from 'the department of no' into cross-functional thought partners," he explained. He argued that enthusiasm for AI inside a legal team removes it as the blocker for wider adoption: "Other teams see what we're doing and they realize they can do it too."